**Verifying readiness once the old key is gone**

The last step of a key replacement on a Claude Code self-hosted Agent Proxy is to see that the proxy is ready after the old key's revocation. For Kubernetes pods, a pod listing taken two minutes after revoking is enough, with every pod showing as ready, provided the readiness probe is `/readyz`. Otherwise, query that same `/readyz` path on port 8081 from the machine that runs the proxy, and look for an answer that settles on `200`:

```bash
curl -s -o /dev/null -w '%{http_code}\n' http://127.0.0.1:8081/readyz
```